An admin may see Claude Code Review begin a review that the repository's **Review runs** option (Once after PR creation, After every push, or Manual) would not trigger, or see automatic reviews come to a stop. Both behaviors can occur in a repository that contains a Claude Approvals policy file, so that file is one thing to check for.